`io.modelcontextprotocol/clientInfo` and `io.modelcontextprotocol/serverInfo` identify the two parties of a Model Context Protocol (MCP) exchange in protocol version `2026-07-28`. The first belongs in the `_meta` of a request, the second in the `_meta` of a result. Both supply identification and versioning information for display, logging and debugging. A server's entry looks like this:

```json
{
  "_meta": {
    "io.modelcontextprotocol/serverInfo": {
      "name": "example-server",
      "version": "1.0.0"
    }
  }
}
```